A finance director at a furniture manufacturer wants to ask an AI assistant about this quarter's numbers, but pasting figures into a chat by hand means working from a copy that starts aging the moment it is made. She goes looking for a way to let Claude work with the current figures.

Aleph is the listing that matches her need. It appears in the Claude Marketplace on claude.com, under plugins, with the tagline "Ask, analyze, act on FP&A data". FP&A stands for financial planning and analysis. According to the listing, Aleph connects Claude to a user's live finance data, which is the difference from a pasted copy. The page is at https://claude.com/marketplace/plugins/aleph, and it carries an "Add to Claude" link that opens in a new tab.